One analyst uploads a `formatting-sales-reports` Skill programmatically, and every colleague in the same workspace can then use it. Teams on Claude Models on Google Cloud (Anthropic managed) should not expect the same result, because sharing of Agent Skills works differently on that platform. Outside that exception, availability to all workspace members follows from the workspace-scoped distribution that the Skills API provides.